A maintainer named Tobiah keeps an inventory of the third-party code inside every repository his team clones. After adding the Claude Code Migration Kit, a set of prompts, templates and scripts for language migrations with Claude Code, he notices an example named after a config-file library. He wants to know which package it was and whether a copy now sits in his tree.

The example is run1-toml, the kit's first dogfood run, in which the kit was used on a real project. That run migrated toml 0.10.2, the PyPI package by uiri and contributors, released under the MIT license. The package was "analyzed, never vendored": its code was studied for the migration but not copied into the kit. Tobiah can record that the kit refers to toml 0.10.2 without shipping it.